In a roadmap review, a long pile of customer quotes accomplishes less than one sharp line. The supporting material need not disappear, though: Claude Cowork can lead each feedback theme with its strongest quote and link the rest below. The instruction that produces this layout in a Voice of Customer brief is "pull the best verbatim for each," a request for the single best example per theme.